Perspective AI describes its intended audience in its Claude marketplace listing. The connector is built for teams at tech and subscription companies, specifically customer success, product, sales and marketing. The listing says these teams need to know why customers subscribe, stay or cancel, and that they "want the answer in days rather than a quarter."